**Looking up one skill by its ID in the Claude API**

A developer who already holds a skill's identifier and wants that skill's record from the Claude API sends a GET request with the ID at the end of the path `/v1/skills/`. What comes back is a Skill object. This operation is named Get Skill, and its full request line is `GET /v1/skills/{skill_id}`.